# Capacity plan: importing 420 allow rules into one Claude Tag Bundle

A platform team keeps a spreadsheet of 420 rules and wants each one to become a domain entry, meaning an allow or block rule, in a Claude Tag Bundle. The import uses the Claude Tag API, a beta feature for Claude Enterprise organizations only.

**Room in the Bundle.** The API adds entries until the Bundle holds 500, and entries that people added count toward that figure. `GET /domains` shows 110 existing entries, which leaves room for 390. The 391st `POST /domains` would fail with `400` and `domain_limit_exceeded`, so 30 rules need another home.

**Option A: combine rules.** The fields in an entry's `match` object are lists, so several path patterns for the same hosts can share one entry. Two limits bound this option. A list takes no fewer than 1 and no more than 100 items, and each path pattern must fit in 1–1,024 bytes. The importer should validate both locally, because a violation comes back as `400` with no error code to identify it.

**Option B: fold rules into existing entries.** This consumes none of the 390 slots. Because a list sent in an update takes the place of the stored list, the importer has to read the current `path_patterns`, add the new ones, and send the whole result.

**Option C: delete unused entries.** Check `read_only` first. When it is `true`, the API lets the script read the entry but rejects both deletes and updates with `400` and `domain_read_only`. That also rules such entries out as targets for Option B.

**Plan.** The team combines 45 rules into 15 entries, which brings the import to 390.